**Edge-case prompts in Agent Skills evals**

An edge-case prompt tests a boundary condition, and an Agent Skills eval set should include at least one. The eval set is the group of test cases used to evaluate a skill's output. Suitable boundary conditions include a malformed input, an unusual request, and a situation in which the skill's instructions might be ambiguous. Such a prompt sits alongside the ordinary test cases and shows how the skill behaves at its limits.